When an engineer on Claude Platform on AWS wants costs broken down in real time, the route goes through the AWS Console to the Claude Console. If a combined figure is enough, the count of Claude Consumption Units (CCUs, the marketplace invoicing unit) is aggregated in AWS Cost Explorer. A team on Claude in Microsoft Foundry that wants its aggregated CCU figure finds it in Azure Cost Management.